`schedule` is the attribute of the Anthropic Terraform provider's `anthropic_beta_deployment` resource that gives a deployment, a configured instance of an agent, its optional schedule. When `schedule` is set, its `cron` attribute is required. Within `schedule.cron`, the configuration supplies `expression` and `timezone`, while `last_run_at` and `upcoming_runs_at` are read-only.

```terraform
schedule = {
  cron = {
    expression = "0 9 * * 1-5"
    timezone   = "America/Los_Angeles"
  }
}
```